Whether a company has one settlement or a pattern of litigation is the recurrence question to weigh before legal costs are added back to EBITDA. Only a truly isolated incident qualifies, and the analysis records the nature of the settlement and considers whether it is normal course of business. These conditions are set by datapack-builder, a skill for building Excel data packs in the investment-banking plugin of Anthropic's financial-services GitHub repository.